# The Speeda Connector: What It Covers and How It Finds Companies

Speeda is a connector listed in Claude's marketplace at claude.com/marketplace/plugins/speeda. It brings Speeda's business intelligence on companies, industries and markets directly into AI apps and tools. The listing sums up the offering in four parts: standardized company financials, industry reports, expert insights and startup data.

A longer description on the same listing adds detail. According to it, users can reach standardized company financials, industry and trend reports written by analysts, expert insights, and primary disclosures. Securities reports and timely disclosures are the two examples of primary disclosures that it names. The listing also states that new data and features are added continuously.

The connector exposes this material through named tools, and nine of them concern looking up companies and their KPIs (key performance indicators). Two carry the word "bulk" in their names: `bulk_lookup_companies` and `bulk_lookup_kpis`. Two others are named for a single company: `fetch_single_company` and `fetch_kpis_by_single_company`. The naming pattern therefore pairs a bulk tool with a single-company tool both for companies and for KPIs.

Five more tools complete the company group. They are `get_company`, `fetch_company_report`, `get_company_industries`, `get_company_issues` and `get_company_issue_by_id`. The last two repeat the plural-and-singular pattern, since one name refers to a company's issues in the plural and the other to a single issue identified by its ID.